A marketing platform charges each client for campaign research done by a multiagent session in Claude Managed Agents. Its invoicing code adds up the `list_cost` found in each thread's `usage`, and a reconciliation test keeps failing because that sum differs from the cost shown for the session as a whole.

The mismatch is expected, and it has two causes. First, the session figure additionally includes session running time. Second, each figure is rounded independently, so the rounded thread amounts need not add up to a separately rounded total.

The session-level figure is the authoritative one. Invoicing should take `list_cost` from the session object's `usage` field or from the `session.usage` event, which report the same totals. The test that demands equality with the thread sum should be removed. Per-thread `list_cost` remains useful for showing how the work was spread among threads.